**Q: What risk analytics come with a `/pre-meeting` doc, and what if only some are available?**

The portfolio analytics block of the `/pre-meeting` template in Anthropic's Claude for Financial Advisors plugin has three lines, and each is omitted independently when its read is unavailable. Volatility and risk drivers are reported as within or outside the reference, the yardstick named in the document's Data Note. Stress test impact is listed worst first and presented as hypothetical shocks on current holdings, not a forecast. Allocation versus the closest model gives the platform's nearest match by name, equity split, risk profile and link. That match belongs to the platform and is not a judgment that the household's split is right. If no analytics ran, the whole block is omitted.